**I've used data connectors that only return a single figure per request. Does the Carbon Arc MCP Server go beyond one-off lookups, say for comparisons over time or between regions?**

It does, according to Carbon Arc's listing in the Claude marketplace. Of the four core functions named for the Carbon Arc MCP Server, two go past single lookups. One is analyzing trends across different time periods and geographic regions, which covers both kinds of comparison you mention. The other is exploring relationships between entities and available data. These sit alongside the remaining two functions, which are getting structured data tables from natural language questions and searching by name for companies, locations and metrics based on available data.